**Q: I'm on a remote Linux box over SSH, with no display. Our company routes Claude Code through its own gateway, and sign-in goes through our identity provider. Can I complete login from there?**

You can, starting with Claude Code 2.1.335. That release, dated December 3, 2026, added a way to finish signing in to your organization's gateway through its identity provider (the service that handles your company's sign-in) from the `/login` command. The addition covered two situations: sessions over SSH, and Linux machines with no display. Your setup matches both.

Check your version in the shell first:

```
claude --version
```

Then start Claude Code on the remote machine and run:

```
/login
```